**Running tool calls from different session threads at once**

*My environment worker handles tool calls one after another, even when they come from separate session threads. Bug, or a setting I missed?*

That is the default behavior, and a setting changes it. Version 2.16.0 (2026-12-01) of the Anthropic Python SDK added `max_concurrent_calls` to both the session tool runner and the environment worker. With a value above 1, the calls of different session threads run concurrently. Passing `None` does the same with no limit. If you leave the option alone, calls still run one at a time. The concurrency that the option enables is between calls of different session threads, which matches your case.

```python
max_concurrent_calls=4     # calls of different session threads run concurrently
max_concurrent_calls=None  # concurrent, with no limit
```